How can a gym-class booking app tell whether a person arriving from Claude wants to type a password or skip that step? Its developer was about to add a question screen, but Claude already reports the answer.

With signing in with Claude (beta; parameters can change), a dialog box appears when someone adds the connector. Choosing **Continue with Claude** puts `idp_hint=claude` on the request that Claude sends to the app's authorization endpoint:

```text
https://auth.example.com/authorize?response_type=code&client_id=CLAUDE_CLIENT_ID&...&idp_hint=claude
```

`CLAUDE_CLIENT_ID` stands for the client ID that the app's server uses for Claude. The parameter asks the booking app to sign the person in with Claude and skip its login form. Choosing **Use a different login** sends the request without the parameter, so its presence or absence reveals which option the person picked.